**What can I use for computer use on Claude Platform on AWS?**

*We prototyped desktop automation with Claude Mythos 5.1 on the Claude API, and now the team wants to move to Claude Platform on AWS. Can we keep the model?*

Plan on a different one, since no Claude Mythos model is listed for the computer use tool on Claude Platform on AWS. The tool, which lets Claude take screenshots and control the mouse and keyboard, is available there in the Messages API for Claude Fable 5.2, Claude Fable 5.1, Claude Fable 5, Claude Opus 5.6, Claude Opus 5.5, Claude Opus 5, Claude Opus 4.8, Claude Sonnet 5.6, Claude Sonnet 5.5, Claude Sonnet 5, and Claude Haiku 5.5.